Follow-up text typed during a tool run can reach Claude without starting the turn over. An application using the Claude Messages API waits for the tool output, sends it in a `user` message, and appends the follow-up immediately afterward as a mid-conversation system message. This relay pattern suits supported models such as Claude Opus 5.6, but not Claude Sonnet 5.5 or Claude Haiku 5.5, which might ignore it. These are the last two entries of `messages`:

```json
[
  {
    "role": "user",
    "content": [
      { "type": "tool_result", "tool_use_id": "toolu_01", "content": "12 passed, 0 failed" }
    ]
  },
  {
    "role": "system",
    "content": "The user sent the following message while you were working: also update the changelog before you finish."
  }
]
```